A marketing analyst at a logistics firm has heard from friends at other companies about a Claude feature that her own desktop app has never offered. Her employer has a Claude Enterprise account with Zero Data Retention (ZDR) for Claude Code, and she asks the IT help desk whether that is the reason.

It fits: the feature is artifacts, and artifacts weren't available to Claude Enterprise organizations with ZDR for Claude Code before. Anthropic's Claude changelog announced that these organizations can now use them in two places, chat and Claude Cowork on desktop. The analyst will not see them automatically, because artifacts stay off until an Owner of the organization turns them on in Organization settings > Artifacts. ZDR doesn't cover artifacts, so Anthropic advises checking that they fit the organization's data policies first.